**Q: Pushed our org policy for Claude Code. How do I confirm it landed on a laptop?**

Ask a developer on that machine to open Claude Code in a terminal and run:

```
/status
```

On the **Status** tab, they should look at the list of setting sources for the entry `Enterprise managed settings`. Managed settings are the organization policy that takes precedence over a developer's local configuration, and administrators deliver them from the Claude admin console, a mobile device management (MDM) system, or a file on disk. Run this check after you finish configuring managed settings. Note that `/status` is typed inside a Claude Code session, not at the shell prompt.